The founder of a podcast-production tool wants a before-and-after number for investors: what her show-notes agent on Claude Managed Agents costs with and without the discount on repeated context. Managed Agents applies prompt caching itself, so the comparison she can make is between two prices for the same requests.

Anthropic calculated its figure that way, from the recorded token counts of Claude Haiku 5.5's October 7, 2026 run on 79 scripted tasks. One price charged every input token at the uncached input price, with output tokens unchanged. The other priced each session by itself, treating each request's prior prompt as a cache read and its new tokens as a 5-minute cache write. The first divided by the second gave a caching factor of 1.7. She can repeat the arithmetic on her own token counts, using her model's rates, because the price of a cache read differs by model.